**Live artifacts and standard artifacts in Claude Cowork: a comparison**

Anthropic's changelog on claude.com distinguishes two kinds of artifact in Claude Cowork. Standard artifacts are the kind Cowork now makes. Live artifacts are the earlier Cowork kind, which certain organizations continue to use.

| | Standard artifacts | Live artifacts |
|---|---|---|
| Place in Claude Cowork | The kind Cowork now makes | The kind Cowork made before the change |
| Background | The same artifacts available elsewhere in Claude, launched first in Claude Code | Still used by organizations with certain configurations |
| Status stated by Anthropic | Generally available | Kept for organizations with customer-managed encryption keys, zero data retention, or a HIPAA-ready configuration |

On the standard side, the main point is consistency across products. Claude Code was the first place this kind of artifact launched, it is what people get elsewhere in Claude, and Cowork has now adopted it. Anthropic states that an artifact made in Cowork works like any other artifact in Claude, and it describes the release as generally available.

The live side is defined by an exception. Three configurations keep an organization on live artifacts: a HIPAA-ready configuration, zero data retention, and customer-managed encryption keys. Having any one of them means the organization carries on with live artifacts in Cowork instead of switching to the kind that first appeared in Claude Code.